A reading specialist receives a neatly formatted set of comprehension questions from an AI system. It looks finished, and with ten minutes before her group arrives she is tempted to print it without reading closely.

Claude Academy's AI Fluency for K-12 Educators course teaches the 4D Framework for AI Fluency, and the competency she needs at this moment is Discernment: critically evaluating AI's work. It is very similar to evaluating student work and curriculum materials, so she can read the questions with the same critical eye she would bring to a published worksheet. Discernment sits in the Description-Discernment loop, the pair that guides effective day-to-day interactions with AI. Its counterpart, Description, is how she communicated the request to the AI in the first place.